# Decision guide: whether to set `organization_id` when listing plugin marketplaces

In the Anthropic Terraform provider, the `anthropic_beta_plugin_marketplaces` data source lists plugin marketplaces. Its schema marks all five arguments as optional: `betas`, `max_items`, `organization_id`, `owner_type` and `source`. For `organization_id`, however, the kind of key in use decides what may be passed, and one kind of key cannot omit it.

**If the key has no organization of its own,** always pass `organization_id`.

**If the key is a `read:org_audit` or `read:compliance_org_data` key created for all of a parent organization's linked organizations,** `organization_id` can name a child organization of that parent. The data source then reads the child instead of the organization in which the key was created. Give the value as the organization's UUID or as its `org_`-prefixed ID.

**If the key is any other key,** the only ID it may pass is that of its own organization.

The errors follow from these rules:

| Situation | Response |
|---|---|
| The value is neither a UUID nor an `org_`-prefixed ID | 400 |
| A key covering a parent's linked organizations names an organization that is not a child of that parent | 404 |
| That key names an organization where the Plugins API is not available | 404 |
| Any other key names an organization other than its own | 404 |

A 400 therefore points to the format of the value. A 404 has three listed causes, so the type of key and the target organization both need checking.